An indie game maker wants to ship two things: a code archive for tinkerers and a compiled build for players. Both would include imageio 2.37.0, and he wonders what he must keep with each. The third-party notices of the GitHub repository anthropics/skills list imageio 2.37.0 under the BSD 2-Clause License and reproduce its text.

That license permits redistribution and use "in source and binary forms, with or without modification," provided two conditions are met. First, redistributions of source code must retain the copyright notice, the list of conditions and the disclaimer. Second, redistributions in binary form must reproduce those same three items "in the documentation and/or other materials provided with the distribution."

For the code archive, he leaves the notice, conditions and disclaimer in place. For the compiled build, he copies them into the documentation or other materials that come with it.